Consider what happens after `inference-worker@my-project.iam.gserviceaccount.com` is deleted and someone later creates a fresh Google service account at that address. The email repeats, but the numeric unique ID does not, since Google never issues one twice. A federation rule that grants Claude API access through Workload Identity Federation stays protected in this case when it pins that ID, carried in the `sub` claim, together with `email`.

```json
"claims": {
  "sub": "104892101234567890123",
  "email": "inference-worker@my-project.iam.gserviceaccount.com"
}
```